Priya runs the booking app for an outdoor climbing school. Customers ask the app's Claude-powered assistant whether it will rain on Saturday, and she already has Ruby code that fetches conditions. She needs a way to hand that code to Claude as something it can call.

In the Anthropic Ruby SDK this is a tool, defined in four parts. She subclasses `Anthropic::BaseTool`, describes the tool with `doc "..."`, attaches an `Anthropic::BaseModel` subclass listing the arguments with `input_schema`, and implements `call` with her own logic. The input schema must be specified; it is not optional.

```ruby
class GetWeatherInput < Anthropic::BaseModel
  required :location, String, doc: "The city and state, e.g. San Francisco, CA"
end

class GetWeather < Anthropic::BaseTool
  doc "Get the current weather in a given location"
  input_schema GetWeatherInput

  def call(input) = ...
end
```

An instance then goes into a request as `tools: [GetWeather.new]`.